The new unified Claude experience can be set up and managed by Enterprise organizations. Three resources cover it. One is the Help Center article "Set up and manage the new unified Claude experience for your Enterprise organization." The others are two guides: "The unified Claude experience: what admins need to know" and "Claude Cowork and unified Claude security best practices." Claude Academy links all three from its "Set up and govern Claude" page.